# How to aim a file search in Claude Code

Claude Code can search by file name with the Glob tool, by content with the Grep tool, or with shell commands through the Bash tool. On macOS, Linux, and WSL the shell route is the default; naming `Glob` or `Grep` in `--allowedTools` at startup restores both tools.

## 1. Locate files by name

Glob accepts standard glob syntax, where `**` matches directories recursively:

```text
**/*.js          all .js files at any depth
src/**/*.ts      all .ts files under src/
*.{json,yaml}    .json and .yaml files
```

The list arrives sorted by modification time and has a cap. A truncation flag in the result signals that the cap was hit, and a tighter pattern is the answer.

## 2. Restrict a content search

Grep offers two filters. Ask for a file filter and Claude can pass `glob`, for example `**/*.tsx`. Ask for a language and it can pass `type`, for example `py` or `rust`.

## 3. Cross line breaks when the text does

A Grep pattern matches inside a single line unless `multiline: true` is set. Mention it when your target, such as a function signature, is split over several lines.

## 4. Reach files that the shell search skips

The default `grep` in Claude's shell on macOS, Linux, and WSL is the embedded `ugrep`, which drops binary and gitignored files from recursive searches. If text that you know exists isn't found, ask Claude to use the system `grep`:

```bash
command grep -ra
```